**Q: Our architecture review wants one standard way to pull Claude organization events on an ongoing basis. Audit log export or API?**

Standardize on the Claude Compliance API. The audit log export in claude.ai, which owners and primary owners download as a CSV, is significantly narrower: it has a capped lookback window, offers CSV download only, and can't reach chat, file, or project content.

The Compliance API gives you programmatic access to your organization's Activity Feed. Any key with the `read:compliance_activities` scope can fetch the most recent event like this:

```bash
curl --fail-with-body -sS \
  "https://api.anthropic.com/v1/compliance/activities?limit=1" \
  -H "x-api-key: $ANTHROPIC_COMPLIANCE_ACCESS_KEY" \
  -H "anthropic-version: 2026-10-21"
```

The feed can be filtered and paginated, which suits a job that runs repeatedly.